**Ralph Loop: what do I type to start it?**

Use the `/ralph-loop` command, followed by your prompt in quotation marks and then the options. The example given for the Ralph Loop plugin in the Claude plugin marketplace is:

```
/ralph-loop "your prompt here" --max-iterations 10 --completion-promise "DONE"
```

The quoted text is the prompt that the plugin feeds to Claude again on every iteration. The `--max-iterations` option sets the iteration limit, which is 10 in this example. The `--completion-promise` option sets the completion promise, the text Claude outputs to end the loop, here "DONE". Replace the placeholder prompt with your own task description.